A chess-analysis app has a slider that lets players ask for deeper reasoning on any move, and each nudge changes `effort` or `thinking` at the top level of the Claude API request. Players who fiddle with it produce far fewer cache reads.

Changing `thinking` or `effort` always invalidates the messages cache, the tier holding the conversation. On models that render the thinking configuration ahead of tools and system, it invalidates those two caches as well, so the damage is model-specific and can be total.

The recommended design is to pin thinking and effort settings per route instead of varying them per request. The app could offer a quick-hint route and a deep-review route, each with fixed values. For `effort` alone, some models also accept the change, behind a beta, as a system message inside `messages[]`, which preserves the cached prefix.